Sofia gave her plugin tests permission to run shell commands on her work laptop, yet each run is still refused, and the message scrolling past ends mid-sentence.

With Claude Code's `claude plugin eval` (v2.1.269 or later), built-in tools beyond the read-only set need a grant such as `--allow-tools Bash Write`. When Bash is granted and runs are still refused, the next step is to read the full error, because the per-run progress line cuts it short. The complete text is in the summary table's `NOTES` column, or in the run's `error` field under `--json`:

```bash
claude plugin eval . --json --allow-tools Bash
```

The full error tells Sofia which of two problems she has. If it names a managed setting, hers is the case of shell grants refused on a managed machine. If it names none, it is the case of shell grants needing a sandbox.